**`false` in the managed `enabledPlugins` setting**

The `enabledPlugins` key in Claude Code managed settings can block a plugin as well as require one. Giving a plugin the value `false` has two effects: Claude Code blocks it at every scope, and the plugin disappears from the marketplace listing. The entry uses the `plugin-name@marketplace-name` form.

```json
{
  "enabledPlugins": {
    "deploy-helper@your-marketplace": false
  }
}
```